`git lfs install --local` writes the Git LFS filter into the repository's own `.git/config` rather than your global git config. With that setup, a worktree that Claude Code creates contains LFS pointer files in place of the real files. Fetch the real content from inside the worktree:

```bash
git lfs pull
```

Plain `git lfs install`, without the flag, writes to the global config, so it isn't affected.